Reviewing, verifying and deciding remain the lawyer's job, while reading documents, applying the team's playbook, spotting issues and drafting the memo fall to the software. Under that split, nothing the software hands over counts as a legal conclusion. Each output is a draft for an attorney to review, and it comes cited, flagged and gated. These are the terms that Anthropic's README sets for the `ai-governance-legal` plugin in the claude-for-legal GitHub repository.